**The `usage` object**

`usage` is the part of a Claude Messages API response (type `BetaUsage` in the beta API) that reports billing and rate-limit usage. Anthropic's API bills and rate-limits by token counts. Those counts will not match the visible content of a request or response one-to-one, because the API transforms each request into a format suitable for the model and parses the model's output before returning it. As an example, `output_tokens` is non-zero even when Claude returns an empty string.